**Information disclosure rule for MCP Server Cards**

MCP Server Cards, the HTTP metadata documents that describe remote Model Context Protocol (MCP) servers, are public by design. SEP-2127 (created 2026-01-21) therefore states that servers MUST NOT include credentials, internal network topology, proprietary logic, or user/session-specific data in a card. The rule appears among the security implications of the proposal, which is Final and kept as a historical record; the full threat model is maintained in the `experimental-ext-server-card` repository.